**`region="us"` in the Python SDK versus the URL in cURL**

`region="us"`, passed when the Python `AnthropicVertex` client is created, selects the US multi-region endpoint of Claude Models on Google Cloud (Google managed):

```python
from anthropic import AnthropicVertex

project_id = "MY_PROJECT_ID"
client = AnthropicVertex(project_id=project_id, region="us")
```

The same rule holds across endpoint types: the region value given at client creation determines whether the SDK uses a global, multi-region or regional endpoint. A cURL request has no client object. There, the endpoint type appears in two parts of the URL, namely the host and the `locations` segment.